**Office agents OTEL traces: how do I tell tool calls apart, and reads from writes?**

Five attributes on the `agent.tool_execution` span, which Office agents send to a custom OpenTelemetry collector once per tool call, cover this. Two identify the call: `tool_name` names the tool (examples are `get_cell_ranges`, `execute_office_js` and `edit_slide_xml`), and `tool.id` is unique to that invocation. The other three classify it:

- `tool.caller` is `server` or `client`.
- `tool.owner` is `first_party`, `mcp` or `server`.
- `tool.read_write` is `read`, `write` or `read_write`.

For a list of calls that involve writing, filter `tool.read_write` on both `write` and `read_write`. These traces are available to Claude Enterprise organizations and to direct-provider deployments on Amazon Bedrock, Google Vertex AI, or a gateway.